**Our team uses several languages with Claude Managed Agents. What's the method for seeing which repos are mounted on a session in each SDK, and is there a command-line version?**

List the session's resources, which include its mounted GitHub repositories and their IDs. Claude Managed Agents is in beta, and the method name follows each language's conventions:

| Language or tool | Call |
| --- | --- |
| Python, TypeScript, Ruby | `client.beta.sessions.resources.list()` |
| Go, C# | `client.Beta.Sessions.Resources.List()` |
| Java, Rust | `client.beta().sessions().resources().list()` |
| PHP | `$client->beta->sessions->resources->list()` |
| CLI | `ant beta:sessions:resources list` |

All of them correspond to the HTTP request `GET /v1/sessions/{session_id}/resources`. In Python, for example, you pass the session's ID: `client.beta.sessions.resources.list(session.id)`.